A UMAP plot colored by Leiden cluster and by sample is the end product of the usage example for the bio-research plugin's MultiVI pipeline:

```python
mdata, model = analyze_multiome(
    adata_rna,
    adata_atac,
    batch_key="sample"
)

sc.pl.umap(mdata, color=['leiden', 'sample'])
```

Those clusters are computed on the joint latent space. After training, `model.get_latent_representation()` is written to `mdata.obsm["X_MultiVI"]`, and `sc.pp.neighbors(mdata, use_rep="X_MultiVI")`, `sc.tl.umap(mdata)` and `sc.tl.leiden(mdata)` run in that order. All of this happens at the end of `analyze_multiome`, defined in the scvi-tools skill's MultiVI reference.